**The Attentive plugin for Claude**

Attentive appears among the plugins in the Claude marketplace, where it carries the tagline "Attentive, inside the AI tools you already use." The plugin is built on the Attentive MCP server, the component that connects a user's Attentive account to Claude and to other AI assistants.

The marketplace listing describes its audience as marketers. A marketer describes the desired result in plain language, and through the server can build, launch and analyze messaging programs. That scope is not identical for everyone: which channels and features a user gets is determined by their Attentive account and the capabilities enabled on it. Reporting follows the same rule. Users can query how campaigns and journeys are performing, and the metrics they can query are those available for their account.

Two further properties shape daily use. First, a person who manages several Attentive accounts can move between them, limited to the accounts that person has access to. Second, the server gives AI assistants an instruction about consequential actions. Assistants are told to ask the user for confirmation in three situations:

1. before creating or changing content,
2. before scheduling sends,
3. before changing live programs.

This confirmation step is an instruction issued by the Attentive MCP server to the assistant, and it covers both new material and programs already running.